An SDK or API name used in a Zoom Meeting SDK macOS app may differ from one version to another, so current names should be checked before a release goes out. They can be compared with the official documentation, such as https://marketplacefront.zoom.us/sdk/meeting/macos/annotated.html, or with raw docs such as `raw-docs/marketplacefront.zoom.us/sdk/meeting-sdk/macos/`. This caution about version drift comes from the Zoom plugin for Claude, in its Meeting SDK macOS 5-Minute Preflight Runbook (anthropics/knowledge-work-plugins).